**Getting brand files filed and reviewed from Claude**

Four content-management actions are described together in one Claude marketplace listing: uploading files, sorting those files into folders or collections, applying metadata, and routing assets straight through review workflows. A user with a new brand file could, for example, upload it, place it in a collection, add metadata and send it for review. The plugin whose listing names these actions is Frontify, on claude.com.